**Who can rewrite the rules for every repository?**

During an access review, an IT administrator named Beatriz finds a small repository called `claude-config` that many engineers can push to directly. It holds little more than one YAML file and looks harmless.

That repository is the config repository for a Claude Approvals organization policy. Its `.claude/approvals.yml` says who has to approve pull requests, and when Claude may approve them, across the GitHub organization's repositories that have the Claude GitHub App installed. Approvals reads policy files from the default branch, so anyone who can push there can change the rules for the organization's other repositories.

Beatriz should protect the default branch of `claude-config`. Anyone setting up a new organization policy does the same early, after creating the repository and installing the App and before writing and merging the rules.